Rafael inherited a chip-design server with two old shortcuts: `/work/users` points to the folder holding everyone's home directories, and `/work/keys` points to an engineer's `~/.ssh`. He is deciding which paths to permit for Claude.

For Claude Desktop SSH remote sessions, where Claude Code runs on the remote host, neither symbolic link belongs in `allowedWorkspaceFolders`, and neither does its target. When a link leads to an SSH user's home or a folder that contains one, Rafael lists the folders that people work in inside their homes, such as `~/projects`, and writes each path from `~`, not from the link. When a link leads to a hidden folder in a home, such as `~/.ssh`, or to a folder inside one, he has users work in a folder that isn't hidden and isn't their home, and he lists that folder.